**Migration Note: Replacing a Traditional ML Ticket Router with Claude Haiku 5.5**

A help desk currently assigns tickets with a traditional machine learning classifier and plans to move the job to Claude Haiku 5.5 through the Claude API's Python SDK. The work begins with the wrapper, meaning the function that other code calls and that contains the request to Claude.

**Choosing the signature.** A team starting from nothing can define `classify_support_request(ticket_contents)`, which accepts the ticket text as a string and returns a summary and an intent (the category label). This help desk already has an ML automation, so its wrapper should follow that automation's signature instead.

**Filling in the call.** Whatever the wrapper is named, the request inside it can match Anthropic's ticket routing example:

```python
import anthropic

client = anthropic.Anthropic()
DEFAULT_MODEL = "claude-haiku-5-5"

# Inside the wrapper, after building classification_prompt from the ticket text
message = client.messages.create(
    model=DEFAULT_MODEL,
    max_tokens=2048,
    output_config={"effort": "low"},
    messages=[{"role": "user", "content": classification_prompt}],
    stream=False,
)
```

The classification prompt travels as a single user message, and `max_tokens` is 2048. Effort is a key within `output_config`, here set to `"low"`, the level at which Claude Haiku 5.5 handles simple, high-volume requests such as classification.

**Deciding when to switch.** A wrapper that runs is not yet evidence that the prompt routes tickets well. Prompt quality is hard to gauge until the prompt has been deployed in a test production setting and put through evaluations, and prompts often need rounds of testing and optimization before production. The team judges readiness by comparing results with the success criteria and thresholds it set earlier, for example 95 percent accuracy out of 100 tests.